**Component profile: cloudflared in an MCP tunnel stack**

**What it is.** cloudflared is Cloudflare's open-source tunnel connector. In MCP tunnels on Claude Platform, which are in research preview and must be requested, it is one of two containers in the tunnel stack. The other is the proxy, Anthropic's routing component.

**Other names.** The outbound connector, the tunnel connector.

**What it is not.** It has nothing to do with a Managed Agent.

**Its job.** cloudflared starts the outbound connections from your network to the tunnel edge, which consists of Cloudflare edge servers, and it moves encrypted traffic between that edge and the proxy.

**What it needs from the firewall.** Egress to port 7844 over both TCP and UDP, for the IPv4 range `198.41.192.0/19` and the IPv6 range `2606:4700:a0::/44`. You open no inbound port.

**Its credential.** The tunnel token authenticates the connection that cloudflared makes. The stack needs a second credential at runtime, a server certificate, but that one is used by the proxy. The proxy presents it during the inner TLS handshake with Anthropic's back end, and it has to carry the signature of a CA registered on the tunnel.

| Container | Runtime credential | Used for |
| --- | --- | --- |
| cloudflared | Tunnel token | Authenticating the outbound connection |
| Proxy | Server certificate | The inner TLS handshake |

**What it can see.** Although cloudflared sits on the wire between Anthropic's back end and the proxy, inner TLS means that the MCP payloads it carries are ciphertext to it.